**Which model a Claude Code subagent uses**

An explicit per-spawn model or an agent definition's `model:` field won over the environment-level choice starting with Claude Code 2.1.251, released on August 28, 2026. A subagent whose definition names a model therefore kept that model even with the environment variable set. The variable in question is `CLAUDE_CODE_SUBAGENT_MODEL`, which this release demoted from a blanket override to the default subagent model. Ignoring those overrides for all subagents became possible in 2.1.257 (September 1, 2026) through `CLAUDE_CODE_SUBAGENT_MODEL_FORCE`.